Meeting minutes for a sailing club must arrive as Word files, and the volunteer developer is hunting through the request for the place to declare which document ability Claude may draw on.

That place is the `container` parameter of the Messages API, where Agent Skills are specified. Pre-built Agent Skills extend Claude with specialized expertise for tasks such as creating documents. The `skills` list inside `container`, written `container.skills`, sets which Skills Claude can use. Each entry is an object with a `type`, a `skill_id` and a `version`. For the Anthropic-managed Word Skill, the Python SDK arguments to `client.messages.create` include:

```python
container={
    "skills": [{"type": "anthropic", "skill_id": "docx", "version": "latest"}]
},
tools=[{"type": "code_execution_20260521", "name": "code_execution"}],
```

The `tools` line is there because Skills require code execution. The request's model must support that tool, as `claude-opus-5-6` does.